**How to complete a row in the legal-clinic plugin's Illinois bands file**

The Claude for Law School Clinics plugin, in Anthropic's claude-for-legal repository, leaves `legal-clinic/references/plausibility-bands/IL.md` as a starting structure. A clinic supervisor is expected to supply its ranges and citations before trusting the `/legal-clinic:deadlines` plausibility checks on Illinois matters. The steps below use the statute-of-limitations rows as the example.

1. **Keep one row per deadline type.** The table is meant to hold a row for each kind of deadline the clinic regularly sees.

2. **Read the existing hint.** The personal injury row currently looks like this:

```
| IL statute of limitations — personal injury | `[FILL IN — typically ~2 years]` | 735 ILCS 5/13-202; confirm |
```

The two neighboring rows hint at about 10 years for written contracts (735 ILCS 5/13-206) and about 5 years for oral contracts (735 ILCS 5/13-205). All three figures are unconfirmed suggestions.

3. **Verify and enter the typical range.** The range runs from the triggering event. It is a plausibility window, not a holding.

4. **Cite the governing rule in the Notes column.** The citation gives the student something to recompute the deadline against.

5. **Replace the model-knowledge citation.** Each citation in the file is treated as `[model knowledge — verify]` until it is swapped for a connector-retrieved source or one that the supervisor provides.

6. **Confirm local rules.** The file says local rules must always be confirmed, and it points out that the Circuit Court of Cook County has General Orders and local rules of its own, separate from the statewide Illinois Supreme Court Rules.